**Q: I assume the gap write-up from the reg-gap-analysis skill in claude-for-legal's AI Governance plugin is basically pass/fail, with a note like "more documentation" on the failures. Is that about it?**

No. In Step 3, Claude compares each requirement with current state and records what the regulation says, what the company currently does (from the plugin's CLAUDE.md, AI policy, use case registry or assessment practice), and a gap rating of None, Partial or Full. For a Partial or Full gap it states what is missing, and the skill rejects "more documentation" as too vague. It wants wording like "no human review step is documented for [use case category]". Each entry also gives the effort to close the gap and the risk of non-compliance: penalty range, enforcement likelihood and reputational risk.